**I added a rule telling PR Steward to leave human reviewers' comments to the author. How can I tell whether it's being followed?**

Run a small test with a teammate. Assume your `.claude/skills/steward/SKILL.md`, the file that sets PR Steward's behavior for the whole GitHub repository, contains the line "Leave comments from human reviewers to the author."

1. Wait until the file reaches the default branch, then open a test pull request.
2. Look for the `claude-pr-steward-watching` label, which marks a pull request that PR Steward is watching. If it doesn't appear by itself, comment `@claude steward`.
3. Once the label is on, have the teammate leave a review comment.

Because the rule leaves that comment to the author, PR Steward should push no fix for it.